An operations director with no legal training looks after his company's disputes. He types that the company is accepting a settlement and is asked whether he has gone over it with an attorney. He wants to know why.

That question comes from the settlement-acceptance gate in the `matter-update` skill of the litigation-legal plugin in anthropics/claude-for-legal. When the update is a settlement acceptance, the skill tells Claude to read the `## Who's using this` section of `~/.claude/plugins/config/claude-for-legal/litigation-legal/CLAUDE.md`. If the role there is Non-lawyer, Claude asks, "Have you reviewed this with an attorney?" The reason given is that accepting a settlement has legal consequences: it resolves claims, typically requires a release, and can affect insurance, tax and related matters. If he answers yes, Claude proceeds; without an explicit yes, it does not log the acceptance.